Conversation history on the Claude API keeps earlier images available: Claude has access to every image from previous turns. A new `user` turn therefore contains only its own pictures, labeled and structured like the first ones, and can still ask about the older ones. Each request resends the full history, so the earlier images travel in their original turns. This Python dictionary is such a follow-up turn, with base64-encoded PNG strings:

```python
follow_up = {
    "role": "user",
    "content": [
        {"type": "text", "text": "Image 3:"},
        {
            "type": "image",
            "source": {"type": "base64", "media_type": "image/png", "data": image3_data},
        },
        {"type": "text", "text": "Image 4:"},
        {
            "type": "image",
            "source": {"type": "base64", "media_type": "image/png", "data": image4_data},
        },
        {"type": "text", "text": "Are these similar to the first two?"},
    ],
}
```